Outside contributors send most of the changes to Fatima's open-source translation tool, working from their own copies of the repository. She would like Claude to help tidy up those contributions, and her build pipeline holds deployment secrets.

Claude Code Action works on a pull request from a fork only when `allow_fork_prs` is set to `true`. In that case Claude does not update the contributor's branch in the fork. It pushes to a `pr-N` branch in Fatima's own repository, so the new commits appear there. The action's documentation attaches a warning to this arrangement: keep that branch out of CI that holds secrets. Before turning on `allow_fork_prs`, Fatima should make sure the workflows that use her deployment secrets do not run on `pr-N` branches.